Order problems and conflicts among an RPG Maker project's plugins are the target of one command in the Claude plugin Living World Kit Lite for RPG Maker, made by oasis-b. Besides checking the project's plugin list for those two kinds of trouble, it gives a summary of each plugin's function. That slash command is `/plugin-audit`.